An open-source maintainer keeps a file of review guidance in her repository. After an automated review of an enormous pull request, the comments seem to ignore that guidance, and she can't tell whether it was used at all.

Her file is REVIEW.md, and the place to look is the Code Review check run, the status entry that the review reports on the pull request. The Claude Code 2.1.285 release improved that check run so it says when a repository's REVIEW.md wasn't applied. Two example cases are a very large pull request and a REVIEW.md that is a symbolic link, which is a file that points to another path.

Her pull request may fit the first case, so reading the check run tells her whether the file was skipped. The improvement is to the reporting: the check run now states that REVIEW.md went unapplied.